Agent Skills, the packaged instructions that Claude follows, can degrade agent performance when they trigger incorrectly, conflict with other Skills, or provide poor instructions. Enterprises should require evaluation before any production deployment. Each Skill is evaluated in isolation (the Skill alone) and alongside existing Skills (coexistence testing). Approval depends on verifying triggering accuracy, output quality, and the absence of regressions across the active Skill set.